# Tidied figures versus reported findings in Claude for Manufacturing's OEE rules

Production data often contains values that look wrong. The OEE reference of the `daily-production-report` skill, part of the Claude for Manufacturing plugin, directs Claude to surface such values. OEE is the product of three components: availability, performance and quality. Availability is run time divided by planned production time, a definition that is configured per site.

| Situation | The tidied version | What the skill tells Claude to do |
|---|---|---|
| A component falls outside 0–100% | Clamp it to the nearest limit | Give the actual value and the likely denominator cause, and never clamp |
| Run time exceeds planned production time | Cap availability at 100% | Report it, since the usual cause is unscheduled overtime |
| An asset in the plan has no data | Enter it as 0% | List it as not reported, exclude it from the average, and state the exclusion |

The first two rows often describe the same event. A machine that ran hours it was never scheduled for can log more run time than was planned, and availability then rises above 100%. The reference treats an availability of 118% as a finding about the schedule definition, and it notes that a silent cap hides both the overtime and the definitional problem. Its wording on cause is hedged: excess run time is "usually" unscheduled overtime.

The third row concerns a value that is absent. Excluding the asset from the plant average is only part of the instruction. The report also has to name the asset as not reported and say that it was excluded, so a reader knows which machines the average covers.